**Recording known problems and version history in a slash command**

Known problems with a Claude Code slash command, along with their solutions and workarounds, can be written into the command file's HTML comment, for example "If branch not found: Check branch name spelling". That material goes under TROUBLESHOOTING. A record of what changed and when, which highlights breaking changes and offers migration guidance, goes under CHANGELOG; a sample entry reads `v1.0.0 (2025-01-15): Initial release`. The documentation-patterns reference in the plugin-dev plugin's command-development skill describes both headings.